A market-research tool on Claude Managed Agents delegates parts of each report to subagents. Its interface shows an empty panel for each subagent until a finished message lands, and users assume the tool has frozen.

Event deltas solve this by previewing text while the model is still generating it. Since July 22, 2026, they have been supported on session thread event streams as well as on the session-level stream. The developer connects to the subagent's thread and adds the `event_deltas[]` query parameter, the same one that the session-level stream takes:

```
GET /v1/sessions/{session_id}/threads/{thread_id}/stream
```

Each connection previews just the thread that it is reading. A stream opened on one subagent's thread won't carry previews for the others, so an interface that displays three subagents writing at once needs a connection to each of the three threads.